A DM with Claude in Claude Tag is the place for anything you would send a teammate in a direct message, such as work that is only yours. What happens there stays with you. Colleagues cannot read the answer, and a correction that Claude saves in the DM does not improve the replies they get.